The answer "Infor" is ambiguous when a plant is asked what it runs, because it could mean Infor M3, Infor CloudSuite Industrial or Infor LN. Claude is therefore instructed to ask which product is meant. The distinction decides what follows, since just M3 is supported and the other two are simply recorded by name. This rule comes from the `onboarding` skill of the Claude for Manufacturing plugin.